A freelance contractor adding Zoom meetings to a museum's Unreal exhibit looks up a method and wants to know what it does underneath, and whether the Unreal version behaves differently from the original. Two references divide that answer.

The Unreal Reference Map, part of the Zoom plugin for Claude in Anthropic's knowledge-work-plugins repository, describes how Zoom's API reference for the Meeting SDK for Unreal handles this. According to the map, the reference notes modifications and new methods in the wrapper, the Unreal layer over the SDK, relative to base Meeting SDK behavior. For base semantics that are unchanged, it directs developers to the Windows SDK reference.

So the contractor starts at https://marketplacefront.zoom.us/sdk/meeting/unreal/MSDKUnrealSDKreferencedocs.html and checks whether the method is noted as modified or new. If its base semantics are unchanged, he turns to the Windows SDK reference for its meaning.